Anders is a consultant scoping a scraping job for a travel agency. Today he only needs to settle which fields to collect; next week he will check the site, and the code can wait until the client signs off. Running a complete build in one sitting doesn't suit that schedule.

The Zyte Web Data plugin for Claude Code offers individual stages of its workflow as standalone skills, alongside the full five-stage `/scrape` command. The listing names three. `/scrape-define` builds a schema, the set of fields to extract. `/scrape-spec` explores and validates a site. `/scrape-codegen` generates extraction code. Anders can run `/scrape-define` now, use `/scrape-spec` when he turns to the website, and call `/scrape-codegen` once he is ready for code.